A film-subtitling studio runs agents in two places: a permanent render box that takes job after job, and throwaway machines that each handle one job and are destroyed. Last night a process in each setup was killed outright. The operator asks what must be tidied.

Only the permanent box needs attention. In Claude Managed Agents (beta), a self-hosted worker removes a session's memory store directories during its teardown, and a killed worker never gets that far. On a long-lived host, the store's directory therefore stays under `/mnt/memory/`. Remove it before the next session that attaches the same memory store. A sandbox that serves a single session and is then discarded needs no cleanup.

In both setups, memory edits that had not synced when the kill happened are lost.